**We diffed pass/fail case by case between two Claude effort levels and the lower one looked fine. Is that enough to sign off on the cut?**

No. A decision to cut Claude's effort level needs aggregate non-inferiority over multiple eval runs. That means running the eval several times and showing that the overall quality at the lower effort is no worse than at the current setting. Per-case reads should never be the basis for the decision.

The reason is that failures at lowered effort move between runs. A case-by-case diff captures one arrangement of them, so a case that passed may fail next time, and an apparent regression may vanish. For an eval-driven cost-reduction search, repeat the runs and compare the totals before you approve the cheaper setting.